**Decision guide: does the "Claude Code for Service Delivery" webinar fit your team?**

Anthropic offers an on-demand webinar titled "Claude Code for Service Delivery: Learn from Boris Cherny, Head of Claude Code." The questions below match common needs against what the session covers.

**Does your team deliver professional services to clients?** The webinar is dedicated to professional services delivery teams. One of its three stated topics is how the best delivery teams are using Claude Code to transform client outcomes.

**Are you responsible for updating old systems?** A second topic is how to deliver full legacy modernizations with Claude Code, where "legacy" refers to older software still in use. The session backs this with live demonstrations of real modernization workflows, among them migrations from COBOL, a programming language, to the cloud. According to Anthropic, such migrations shrink from months to weeks.

**Are you weighing Claude Code against alternatives?** The third topic is what is different about Claude Code's approach to long-horizon, complex migrations compared with other tools. "Long-horizon" describes work that runs across an extended stretch of steps and time.

**Do you want to hear from the person who heads the product?** Boris Cherny leads the session, and part of it is reserved for Q&A with him.

A team that answers yes to the first question is the audience Anthropic names; the remaining questions show which parts of the session bear most on its work.